**Limits on Claude tasks only trim the junk runs, so we can skip the eval for that change, yeah?**

Run the eval. Both kinds of limit have a price. A signal is a count Claude can see, such as elapsed time, a last-call message or a task budget, and the pressure to finish that it creates can lower the quality of the work. A stop is enforced outside the model, as with `max_tokens`, a cap on calls per task or a task timeout, and each time one fires the task loses its answer. Setting limits above what healthy tasks need reduces the exposure, but the eval is still where you check both costs: weaker answers from signals and missing answers from stops.